Sending prompts to an organization's own endpoint first is the configuration Anthropic pictured in its August 5, 2026 announcement about security tools checking prompts before they reach Claude. The verdicts involved are the allow or deny answers returned by the organization's AI security server. The pictured screen was the Inference hooks settings, part of a beta for Enterprise organizations, and the option shown turned on was labelled "Enforce verdicts".